The HIPAA status for mid-conversation system messages on Claude Platform is eligible. These messages let a developer add system instructions at a later point in a conversation, on supported models, by appending to the `messages` array instead of editing the top-level `system` field. The status is tied to one applicable endpoint, which is `/v1/messages` with `role: "system"` messages.